A developer who wants to read how interactive user interfaces work over the Model Context Protocol (MCP), and also get the SDK for building them, needs only one GitHub repository. The MCP Apps extension specification and its SDK are hosted together rather than in separate projects. That shared home is modelcontextprotocol/ext-apps, and the package name to look for is `@modelcontextprotocol/ext-apps`.